Dmitri writes editor snippets for his team's Terraform code. He wants a template for the part of an Anthropic workspace definition that covers where retained data goes and whether people at Anthropic review it, so he needs its shape.

The block is `inference_data_privacy` on `anthropic_beta_workspace` in the Anthropic Terraform provider. It has three optional members: `human_review`, `safeguards_storage`, and `transcripts_storage`. `safeguards_storage` takes one of three nested attributes, `external`, `internal`, or `none`. The block needs `efs-2026-10-01` in `betas`; without it, an apply that sets the argument fails.

```terraform
betas = ["efs-2026-10-01"]
inference_data_privacy = {
  human_review        = { type = "enabled" }
  safeguards_storage  = { internal = {} }
  transcripts_storage = { internal = {} }
}
```

Setting `transcripts_storage` needs External Storage enabled by Anthropic, and setting `human_review` needs human review control enabled; otherwise the apply fails with a 400.